Settings > Claude Code is where you manage Claude Code authorization tokens when your Claude Code sign-ins aren't listed in Settings > Account. It applies if you authenticated into Claude Code with your Claude account. Clicking the trash can icon there removes a token and logs you out of Claude Code, while you stay signed in to Claude everywhere else.